A heating and cooling contractor is about to send forty lapsed customers the same email, subject line "We miss you!" His office manager doubts anyone will open it.

The review-reputation skill in Anthropic's Small Business plugin sides with the office manager. A win-back is an attempt to bring a lapsed customer back, and the skill designs it as one message per customer that references something real. Its examples are what the customer bought, what was fixed, and the season their equipment gets serviced. Generic "we miss you" mail, it says, is exactly what these customers already delete.

Applied to the contractor's list, one draft might mention the furnace repair done on the last visit and another might note that the customer's usual service season is coming up. The skill has each message drafted for the owner's approval and sent one at a time.